Winter is coming, and the garden center where Helen works will close two hours earlier on weekdays. Last year customers showed up to a locked gate because the store's Google listing still had the summer schedule. She asks whether she can fix the listing from Claude this time.

Windsor.ai for Social Media is a plugin in the Claude marketplace that manages organic, or unpaid, social media from Claude through Windsor.ai. Its listing says that it can "update Google Business Profile hours and listing details." Google Business Profile is where the garden center's listing and hours are kept, so the new closing time is the kind of change the plugin is described as making.

The same listing says that the plugin publishes local posts to Google Business Profile, which Helen could use to announce the winter schedule, and that it replies to Google reviews.